**Decision Guide: Choosing a Skill in Invoices & Payments for GoHighLevel**

MakeBox's Invoices & Payments for GoHighLevel plugin for Claude includes eight skills, or named tasks: check-unpaid-invoices, more-gohighlevel-tools, record-payment, remind-about-invoices, review-payments, send-invoice, set-recurring-invoices and void-invoice. The questions below sort out four of them, based on their descriptions in the plugin's listing.

**Is it unclear who has not paid?** The skill for this is check-unpaid-invoices. It shows who owes money in GoHighLevel, breaking unpaid and overdue invoices down by customer and by lateness, and it gives totals.

**Did the customer pay, but not through the invoice?** Choose record-payment. When money arrived in cash, by check, by bank transfer or on another terminal, this skill notes it on the GoHighLevel invoice, whether it covers the whole amount or only part.

**Should the invoice not stand at all?** A wrong, double or no longer needed invoice belongs to void-invoice. Before voiding, it shows exactly which invoice is affected and what follows from the step.

**Is the request about something other than billing?** The more-gohighlevel-tools skill reads or changes any part of GoHighLevel other than invoices and payments, and it shows everything MakeBox can do there. Its description says to use it when no other installed skill fits.

**Would another MakeBox plugin for GoHighLevel need its own plan?** According to the listing, one MakeBox plan covers all the tools and all MakeBox plugins for GoHighLevel.